The Capabilities page (claude.ai/admin-settings/capabilities, under **Organization settings** in claude.ai) holds **Require trusted devices** in its **Remote sessions** part. While the setting is on, a private project that someone creates on a trusted device can start out protected, which means that people can use it only on a device they registered as trusted. This protection applies to projects in the new projects experience. Turning the setting off later doesn't lift it from a project that already has it.